Priya joined an immigration clinic mid-year and is about to ask for help outlining a case write-up. She wonders whether she must first explain what kind of clinic this is, where it practices and how her professor supervises, and where the client's facts will come from.

The `memo` skill in the legal-clinic plugin of Anthropic's anthropics/claude-for-legal repository names its inputs. It tells Claude to load the clinic's configuration file for practice areas, jurisdiction and supervision style:

```
~/.claude/plugins/config/claude-for-legal/legal-clinic/CLAUDE.md
```

For the facts of the case, the skill tells Claude to read the intake summary and the case notes. Clinic-wide context therefore comes from the configuration file, and the client's story comes from those two documents. Loading the file is the first step the skill lists, before any issues are framed.